# Walkthrough: Claude Code in Classmethod's Development Workflow

The Japanese cloud integrator Classmethod placed Claude Code throughout its coding workflows, beginning with initial implementation and ending with final review. Anthropic's customer story describes these uses.

**1. Understanding the code.** Developers used Claude Code to get to know existing codebases, which Anthropic reports went 90% faster.

**2. Implementing.** Given a detailed design, Claude Code generated entire logic blocks. Classmethod also said the tool handles implementation based on GitHub Issues. This support covered the company's full technology stack, including Ruby on Rails, Next.js and Terraform.

**3. Testing.** Claude Code created comprehensive test suites, and Classmethod said it handles test descriptions.

**4. Self-review before the pull request.** When the story was written, Classmethod was gradually introducing mandatory AI-powered self-reviews in several projects. In these reviews Claude Code detected security risks and violations of the DRY and YAGNI principles, which meant catching redundant code and unnecessary complexity before either reached production.

**5. Explaining and reviewing the pull request.** Two commands gave Classmethod's engineers instant context and feedback:

```
/explain-pr
/review-pr
```

Anthropic reports time savings at both the writing and the reviewing ends of this workflow. Development time for specific coding tasks fell by up to 90%, and the time spent reviewing code fell by up to 80%.